**Decision guide: does the Logo Generator plugin fit the job?**

Logo Generator is a plugin in the Claude marketplace. Four questions help to match a task against what its listing says that it does.

*Is the goal a finished vector brand mark?* That is the case for which the plugin's brand-mark-drawing-megascenes component is meant. When a person wants a finished vector brand mark, the component tells Claude to create the finished file with MegaScenes and then give the person the file's link.

*Are a brand name and a palette ready?* Those are the two things the plugin draws from. Billed as a brand mark studio, it takes the name and the palette (the brand's colors) and produces a vector symbol together with a wordmark, which is the name rendered as lettering.

*Does the drawing method matter?* Someone who cares how the artwork is made should note the listing's statement that the brand marks are "drawn without a generative media model," that is, without a model that generates media such as images. This is the listing's own claim about the plugin.

*Is MegaScenes a suitable place for the result?* The file is created with MegaScenes, and the symbol and wordmark are saved in the user's MegaScenes library. A person who chooses Logo Generator should expect the work to be stored there and to receive a file link from Claude.